A smart-home voice hub insists that every reply be some device action, so its requests require a tool call. The day the team switches the model to Claude Fable 5.1, every request fails with a 400 error.

The cause is the `tool_choice` parameter. Claude Fable 5.1 and Claude Mythos 5.1 launched on September 1, 2026 without support for the types `any` and `tool`, and sending either one returns a 400 error. The types `auto` and `none` were unchanged, so the hub should change its `tool_choice` type to `auto`.

The team also needs the arguments for actions such as dimming a lamp to match the schema every time. On these two models, schema-conformant tool inputs are guaranteed through strict tool use or structured outputs, so the hub adopts one of those.